**Q: What triggers `tool_name_conflict`?**

On the Claude Messages API with the `inline-tools-2026-09-15` beta header, you can define a tool inside a mid-conversation `role: "system"` message using a `tool_addition` block and a `tool_definition`. The request fails with a 400, and `error.details.error_code` equal to `tool_name_conflict`, when that definition takes a name belonging to a different type of tool.

Reusing a name isn't a problem in itself, since that is how you update a tool's schema. Upgrading is fine as well: a newer version of the same tool is not regarded as a different type, so moving a server tool forward under its name doesn't raise this error. If the new tool really is another type, give it a name of its own.